Once a week, a community theater's script turns rehearsal notes into a cast email through the Claude API. The stage manager's nephew reviews it for savings, finds a few theoretical tweaks, and feels awkward about handing back nothing impressive.

A Claude API cost review states where its shortlist stops. A lever is cut when its savings ceiling is a small fraction of the bill, or when the saving would not repay the approved runs and effort needed to validate it. Validation exercises the model and spends real API money, so a tiny saving may never cover its own test. Most levers miss the cutoff on any given workload, large or small. With a bill as small as the theater's, the shortlist may well be empty. "Nothing here is worth changing" is then a successful finding, and he should report it plainly.